**Server-side fallback is on and nothing has been refused yet**

A Claude API request that uses server-side fallback can be subject to special handling rules before any refusal shows up. Using server-side fallback is one trigger; a response that ends at a `refusal` stop is the other. In either situation, a request with the resumption beta enabled follows a dedicated rule set, and the general refusals and fallback guidance yields wherever they conflict. That rule set is the refusal and fallback handling of Resumable Messages.